A deputy general counsel oversees a cross-border hiring project with tasks spread among several colleagues. His worry is a deadline passing quietly while everyone assumes the work is in hand.

The `expansion-update` skill, in the employment-legal plugin of Anthropic's claude-for-legal repository, checks for this when it is run on a country's expansion tracker, the file holding the project's items. After applying the user's updates, Claude is told to flag any item that meets two conditions: its due date has passed, and its status is still `open` or `in-progress`. The flag looks like this:

```
⚠️ Overdue: [item] — was due [date], owner: [owner]
```

Each flag names the item, the date it was due and its owner, so he knows whom to follow up with. He sees these flags by running `/employment-legal:expansion-update` followed by the country name.